Collecting output from many parallel subagents raises a question of format: free-form prose or structured data. Anthropic's orchestration mode example for the Claude API, where a session switch makes subagent fan-out the default, chooses structured JSON and obtains it by equipping each subagent with a `report_findings` tool. For shell commands the example uses a bash tool that executes locally, namely the Anthropic-defined `bash_20250124`.